Groundskeepers at a golf course plan irrigation with a multi-turn Claude API agent. A developer has just reordered how the prompt is put together, and the diff looks harmless. Reading the code does not prove that prompt caching still works; the response's usage fields do, and they need re-checking after every prompt-assembly change.

Let the loop warm up, then look for this pattern: `cache_read_input_tokens` dominates regular `input_tokens`, and `cache_creation_input_tokens` is roughly one turn's worth rather than the whole conversation. Anything else suggests a cache-breaker, meaning something that alters the prefix between requests.

Two exceptions look unhealthy without being breakers. Input that is mostly unique per-request payload, such as fresh sensor dumps, can never cache. Misses can also be artifacts of concurrent batch processing. Neither case has a fix, so hunting for one wastes time.